**Q: How does growth-pulse define win rate, cycle time, stalled deals and response speed?**

The growth-pulse skill in Anthropic's Small Business plugin builds these four funnel metrics from HubSpot data, and its data-sources reference defines each one:

- **Win rate** is deals closed-won divided by deals resolved.
- **Cycle time** is the median number of days from create to close, counted for won deals only.
- **Stalled deals** are deals with no activity in 14+ days, or deals that are still open although their close date is in the past.
- **Response speed** is the time from contact creation to the first logged activity.

Cycle time therefore leaves out lost deals, and either condition is enough to mark a deal as stalled.